What should the notification say? A developer at a catering company is writing the message that her cleanup bot sends to a colleague whose laptop is still linked to a Claude project that refuses to be removed.

When a thread connected to the owner's computer blocks a delete in the new projects experience, Claude Platform's Compliance API returns a 409 until the cause is removed. The message can offer the owner three choices: disconnect the computer from the thread in Claude, resolve the thread, or delete the thread. Afterward the bot sends the request again:

```http
DELETE /v1/compliance/apps/projects/{project_id}
```

In most cases the owner can instead delete the project in Claude, though that delete can also leave some sessions. If neither route works, the developer contacts the company's Anthropic representative and includes the `request-id` response header.